# Code review: a team runbook for Claude Code cloud sessions

A teammate proposed these steps for working with cloud sessions from the terminal:

```bash
export ANTHROPIC_API_KEY="<key>"   # so cloud sessions can authenticate
claude --restricted                # then create the cloud session from inside
```

**Line 1: the comment names the wrong credential.** Claude Code cloud sessions run on your claude.ai login, whatever credential the local session happens to use. Error messages say so with the sentence `Cloud sessions use your claude.ai login.` With the variable set, the session uses API-key auth in place of that login. If the API doesn't accept the key when Claude Code requests the organization's cloud-session policy, a shell command using a flag such as `--cloud` or `--teleport` fails with a message opening `Cloud sessions aren't available:` (v2.1.296 and later). That message can name `ANTHROPIC_API_KEY` and tell you to unset it or run in a shell without it.

**Line 2: this step is always refused.** A session started with `--restricted`, a flag available from v2.1.248, does not create cloud sessions. The new session would run outside the restricted process and would not enforce restricted mode. Claude Code stops on the client without contacting the server, creates nothing, and prints:

```text
Cloud sessions cannot be created from a --restricted session: they would not enforce it.
```

**Requested change.** Split the runbook in two. Work done in a restricted session runs locally there. People who control how their session is launched can start a fresh one without the flag and create the cloud session from it:

```bash
unset ANTHROPIC_API_KEY
claude
```